Devon was recently promoted to category manager for outdoor gear. Leadership has announced an AI push, and the store staff are waiting to hear what changes for them. Devon sits between the two and is not sure what his part is.

Anthropic's Enterprise AI Transformation Guide for Retail places his role in middle management, a group it describes as category managers, digital marketing leads, store directors and customer service managers. According to the guide, these managers bridge strategy and execution. It gives them four tasks: identify high-value AI use cases in their own domains, drive adoption while maintaining quality standards, measure impact, and provide feedback to improve AI accuracy. Devon's first task, then, is to look within outdoor gear for the uses of AI that would be most valuable.